**Design note: how the Anthropic PHP SDK ties package versions to Claude API versions**

Two version identifiers matter to a PHP application that calls Claude. One is the version of the SDK package, installed from Packagist under the name `anthropic-ai/sdk` and developed on GitHub at `anthropics/anthropic-sdk-php`. The other is the Claude API version, which every request to the Claude API uses.

*Package versions.* The PHP SDK follows the conventions of SemVer, short for semantic versioning. One classification is specific to this package and concerns PHPDoc type definitions, the type annotations written in comments that play no part at runtime. When those definitions are improved, the package counts the change as non-breaking.

*API versions.* The SDK's major version determines the API version. Requests go out with whichever API version was current on the release of that major version. Releases that share a major version therefore share an API version, and the route to a newer API version is an upgrade to a newer major version of the SDK.

*The concrete boundary.* API version `2026-10-21` is first used by PHP SDK version 1.0.0. A release earlier than 1.0.0 does not use it.

*Consequence for planning.* A team that keeps `anthropic-ai/sdk` on one major version also keeps its API version fixed. Adopting `2026-10-21` from an earlier release means upgrading to 1.0.0, so the package upgrade and the API migration belong in the same piece of work.